# Why tenants can see each other's context in the Claude Agent SDK

The Claude Agent SDK runs each session as a `claude` CLI subprocess. By default it reads settings and `CLAUDE.md` memory files from the filesystem. When one container serves several tenants (separate customers of your service), those files can carry one tenant's context into another tenant's session.

Four options together close the filesystem paths:

1. **Settings.** An empty list, `settingSources: []` in TypeScript or `setting_sources=[]` in Python, skips user, project and local settings.
2. **Auto memory.** The contents of `~/.claude/projects/<project>/memory/` load into the system prompt whatever `settingSources` says, so the empty list is not enough. Set `CLAUDE_CODE_DISABLE_AUTO_MEMORY=1` in `env`.
3. **Global config.** Point `CLAUDE_CONFIG_DIR` at a directory for that tenant alone, so that tenants don't share `~/.claude.json`.
4. **Working directory.** Pass the tenant's own directory as `cwd` on every `query()` call.

Build both directory paths so that no other tenant can read them.

In TypeScript:

```typescript
import { query } from "@anthropic-ai/claude-agent-sdk";

declare const prompt: string;
declare const tenantDir: string;
declare const configDir: string;

for await (const message of query({
  prompt,
  options: {
    cwd: tenantDir,
    settingSources: [],
    env: {
      ...process.env,
      CLAUDE_CONFIG_DIR: configDir,
      CLAUDE_CODE_DISABLE_AUTO_MEMORY: "1",
    },
  },
})) {
  // ...
}
```

In Python, inside an `async` function:

```python
from claude_agent_sdk import query, ClaudeAgentOptions

async def run(prompt: str, tenant_dir: str, config_dir: str):
    async for message in query(
        prompt=prompt,
        options=ClaudeAgentOptions(
            cwd=tenant_dir,
            setting_sources=[],
            env={
                "CLAUDE_CONFIG_DIR": config_dir,
                "CLAUDE_CODE_DISABLE_AUTO_MEMORY": "1",
            },
        ),
    ):
        ...
```

The TypeScript version uses top-level `await`, so save it as an `.mts` file or set `"type": "module"` in `package.json`.